**Worked example: a platform team brings up a self-hosted Claude Code environment**

A platform team on an Enterprise plan wants Claude Code cloud sessions to reach an internal git host and internal services from inside its network. Self-hosted environments fit this need. They are in public beta on Team and Enterprise plans and off by default, so the feature has to be enabled first.

*Getting one session to run.* The team follows the basic sequence. It installs Claude Code, creates an environment (a named destination for cloud sessions) in claude.ai admin settings, and starts a runner, the program that executes sessions on the team's host. A developer then routes the first session by choosing the new environment in the environment picker. Anthropic's control plane places the session on the environment's queue, and the runner claims it, clones the chosen repository, and starts a Claude Code process.

*Shaping the sessions.* With the path working, the team reviews what it can customize: wrapper scripts, lifecycle hooks, on-demand runners, MCP servers, and permissions. It wants every session to have credentials of its own, so it picks a wrapper script, which is a way to supply per-session credentials.

*Checking changes before rollout.* The team will rebuild its runner image over time and wants to catch a broken build early. It adds an end-to-end test to its pipeline: a CI smoke test that verifies the runner image before that image is promoted.

Execution now happens on the team's hosts, while session orchestration, queueing, and the claude.ai interface remain on Anthropic's infrastructure.